**Ask an engineer: should I split long prompts to get a cheaper rate?**

*"My Claude API app compares product manuals and sends about 300,000 tokens per request, most of it cached. Would smaller requests get a lower price per token?"*

The answer turns on the model you call.

**On Claude Mythos Preview or a Claude 4.6 or later model other than Claude Haiku 5.5, no.** These models bill the entire 1M token context window at standard pricing, so a 900k-token request and a 9k-token request pay identical per-token rates. Your caching savings are safe too, because prompt caching and batch processing discounts hold their standard rates across the full window. What a cache read costs differs by model, but on these models it does not rise with prompt size.

**On Claude Haiku 5.5, yes, if each request ends up at 100,000 prompt tokens or fewer.** This model has two price sets, and a prompt over 100,000 tokens gets the higher one. "Mostly cached" does not help with the threshold, because uncached tokens, cache reads and cache writes all add to prompt length. Your 300,000-token request pays the higher prices even when part of it is a cache hit.

Pricing on Claude Haiku 5.5 looks at one request at a time. If you send a 60,000-token request and later a 300,000-token one, only the second pays the higher prices, and the first keeps the prices it was billed at.

Before restructuring anything, measure. Token counting estimates a request's input tokens with its tools included, and it works even for models that have no listed tool use system prompt count. That estimate shows which side of 100,000 a Claude Haiku 5.5 prompt is likely to fall on.